**`SpendLimits.Set` in the Anthropic Go SDK (beta)**

`client.Beta.Organization.SpendLimits.Set` sets an organization spend limit. This beta method of the Anthropic Go SDK accepts a context and an `anthropic.BetaOrganizationSpendLimitSetParams` value, issues POST /v1/organizations/spend_limits, and returns `(*anthropic.BetaSpendLimit, error)`. It is one of four methods on the `SpendLimits` service: `Get`, `List`, `Delete` and `Set`. The service has neither a `New` method nor an `Update` method.

```go
var params anthropic.BetaOrganizationSpendLimitSetParams
// fill in params before sending
limit, err := client.Beta.Organization.SpendLimits.Set(ctx, params)
// limit: *anthropic.BetaSpendLimit
```